A library catalog app in Java asks Claude for book records. Its developer keeps a long paragraph in the prompt that explains what each field should hold, and the paragraph drifts out of date whenever the classes change.

Those explanations can live on the classes. For structured outputs, the Claude Java SDK derives a JSON schema from Java classes, and Jackson annotations from `com.fasterxml.jackson.annotation` add descriptions to it. `@JsonClassDescription` describes a whole class, and `@JsonPropertyDescription` describes one field or getter method.

```java
import com.fasterxml.jackson.annotation.JsonClassDescription;
import com.fasterxml.jackson.annotation.JsonPropertyDescription;

static class Person {
    @JsonPropertyDescription("The first name and surname of the person")
    public String name;
}

@JsonClassDescription("The details of one published book")
static class Book {
    public String title;
    public Person author;
}
```

The text becomes part of the derived schema, so each explanation is edited in the same place as the field it describes.